`/mcp` and `claude mcp login <name>` are the two ways Claude Code signs you in to an HTTP or SSE Model Context Protocol (MCP) server that uses OAuth 2.0. Run `/mcp` inside an interactive session, or run `claude mcp login <name>` in your shell. Two exceptions apply: some servers need pre-configured credentials before you can sign in, and some Anthropic-hosted connectors are connected on claude.ai instead.